**An upgraded client no longer understands an older server's background jobs**

Priya maintains a video-transcoding server that speaks the Model Context Protocol (MCP). She built its long-running jobs on the experimental tasks feature in the `2025-11-25` release. A partner has since rewritten their client around the newer Tasks extension, and Priya assumed the two would still talk to each other.

They will not, at least for tasks. SEP-2663, the Final-status proposal created on 2026-04-27, states that the experimental `2025-11-25` tasks feature is not wire-compatible with the `io.modelcontextprotocol/tasks` extension. A task is a handle that a server returns from `tools/call` so that the client can poll for the result later. Both designs use tasks, but their messages differ. Priya has to treat the extension as a separate implementation. SEP-2663 records the design as accepted, and the current MCP specification is authoritative for later changes.